**Decision guide: another session, a subagent, or neither?**

In Claude Code, extra work can go to a parallel session, to a subagent, or into the queue of the session you already have. Three questions settle which.

**Is it a separate task that touches different files?** Open a parallel session. This is a whole Claude Code instance in its own Git worktree, with a conversation and context window that belong to it alone. Choose it when the aim is to have more tasks in flight. The plan from plan mode shows where the work is independent enough to divide this way.

**Is it a separate task that shares files with one already running?** Do not parallelize it. Tasks that edit the same files go into one session and are done in sequence.

**Is it a job that keeps recurring across tasks?** Make it a subagent. A subagent is a scoped helper that runs within a single session, with its own context window and tool limits. Choose it when the aim is to keep a session's attention on its own task. Good candidates include these:

| Subagent | What it does |
|---|---|
| Code simplifier | Removes needless complexity once the main agent has finished |
| Verifier | Runs the app and checks its behavior |
| Researcher | Explores the codebase and reports back without flooding the main context |

Suppose you have an authentication feature, an unrelated rate-limit fix in other files, and a need to confirm that the app works after each. The feature and the fix become two parallel sessions. The confirmation recurs in both tasks, so it becomes a verifier subagent.